**Q: Finance wants Claude usage and cost for our whole parent organization. Can one key report that?**

Yes, a key with the `read:analytics` scope created at the parent organization level reports usage and cost across the parent. It's available under two conditions: you have Centralized Management, and at least one organization under the parent is on the Claude Enterprise plan.

A parent organization owner or admin creates it:

1. Open the API keys page of admin.claude.com (https://admin.claude.com/api-keys), under **Identity and access**.
2. Click **Create key**.
3. Name the key and select `read:analytics`.

A key made in claude.ai won't do this job, because it covers only your own organization.